Ingrid maintains internal tooling for a logistics company. Several of her company's Claude API keys carry outdated details, and she wants a script that changes an existing key in place instead of creating a replacement.

The Claude API has an Update API Key endpoint for this job. It is called with the `POST` method at `/v1/organizations/api_keys/{api_key_id}` on the host `https://api.anthropic.com`. The part in braces is a path parameter named `api_key_id`, a string that holds the ID of the key to update. Her script puts each key's ID into the URL, so the ID does not go into the request body.

```bash
curl https://api.anthropic.com/v1/organizations/api_keys/$API_KEY_ID \
    -H 'Content-Type: application/json' \
    -H 'anthropic-version: 2026-10-21' \
    -H "Authorization: Bearer $ANTHROPIC_API_KEY" \
    -d '{"name": "Routing Service Key"}'
```

Each call addresses one key, the one whose ID appears at the end of the path.